**How do I get an admin OAuth token for Anthropic's Admin API on my laptop?**

*I need to list our service accounts and my Admin API key gets rejected. How do I log in for a token?*

Service account endpoints in the Admin API, which manages your Anthropic organization, accept only an OAuth token with the `org:admin` scope. For interactive use, log in with the `ant` CLI under a profile reserved for admin work:

```bash
ant auth login --profile admin --scope "org:admin" --base-url https://api.anthropic.com
```

The separate profile matters because it keeps your everyday `ant` commands from running with elevated access. Before logging in, run `ant profile list` and note which profile has the `*`, so you can switch back to it afterwards. This login is for a person at a terminal; CI jobs should use a federation rule.